**The `app.entrypoint` metric attribute**

`app.entrypoint` is an OpenTelemetry metric attribute that carries the entrypoint of a Claude Code session. It was added in Claude Code 2.1.152, released May 27, 2026. The attribute was opt-in, so it was included on metrics only after being enabled with this variable:

```
OTEL_METRICS_INCLUDE_ENTRYPOINT=true
```